**A ski resort's chat helper is tied to one region**

A ski resort answers questions about lifts and lessons with Claude Haiku 4.5, called through Claude Models on Google Cloud (Google managed). When the project began, the developer pointed the client at a single region's endpoint. Before the season opens, the helper is due to move to Claude Sonnet 5.6, and changing the model name alone won't be enough.

Regional endpoints on this platform don't serve Claude Sonnet 5.6. Requests have to go to a global endpoint or a multi-region endpoint, so the endpoint setting changes together with the model.

Teams migrating from Claude Haiku 4.5, Claude Sonnet 4.6, Claude Sonnet 4.5 or Claude Sonnet 4 should all look for regional endpoints in their Google Cloud configuration and replace them.